**Building paths for a case-triage script**

Yusuf writes a script for a debate-practice app that should pull flagged cases out of the company's Cloud Storage bucket and drop replies back in. He has guessed at paths from the bucket root, and his account is denied anyway.

In customer-owned storage for Enterprise Frontier Safeguards (EFS, in beta), where your own team reviews Safety Cases, the Safety Case files sit in a folder named after your Anthropic organization ID:

```
<organization ID>/review-cases/<id>.json
<organization ID>/review-responses/<case_id>.json
```

Correct paths solve half of his problem. The setup file doesn't give your team access to review or respond, so Yusuf's company grants it in Google Cloud IAM, limiting read access to the folders that review needs and create access to `review-responses/`.